Leila's tutoring app passes its lengthy teaching guidelines to the Claude API as an ordinary Python string. She has learned that repeated content can be stored and reused, but a bare string leaves her nowhere to attach the setting.

Prompt caching needs the system prompt in a structured form. Leila converts the string into a text block that carries cache control:

```python
if system:
    params["system"] = [
        {
            "type": "text",
            "text": system,
            "cache_control": {"type": "ephemeral"}
        }
    ]
```

Here `system` is her original string and `params` holds the request parameters. The value is now a list containing one block: `"type"` is `"text"`, `"text"` holds the guidelines, and `"cache_control"` marks the block for caching. Her first request writes the prompt to the cache, and later requests with the identical prompt read it back.